**Downloading an earlier file later in a Claude chat**

You don't have to download a document the moment Claude finishes it. While the conversation continues, you can keep asking questions or requesting more files and come back afterward to get the earlier one. This holds for files made with Claude's code execution and file creation capability, such as .xlsx, .pptx, .docx and PDF files, which stay downloadable throughout the conversation.